**How do I turn on debug logs in the Zoom Meeting SDK Web, and how can I debug on a phone?**

Pass `debug: true` at initialization. In Client View it goes to `ZoomMtg.init()`, which logs to the console, and in Component View it goes to `client.init()`. For mobile debugging, the troubleshooting guide in the partner-built Zoom plugin (anthropics/knowledge-work-plugins) recommends vConsole, created only when the user agent indicates a mobile device.

```javascript
// Client View
ZoomMtg.init({
  debug: true,
});

// Component View
client.init({
  debug: true,
});

// Mobile
if (/iPhone|iPad|iPod|Android/i.test(navigator.userAgent)) {
  const vConsole = new VConsole();
}
```